An outdoor-photography planner asks Claude about conditions in Paris, and the screen stays blank: the first reply requested a weather lookup, and the Python app never followed up.

On the Claude API, a tool call with adaptive thinking (Claude determines when and how much to think) takes two `client.messages.create` requests with the same settings. In the first, Claude Opus 5.6 calls the tool and might think beforehand. The second resends the question, the assistant's unchanged content, including any `thinking` blocks, and the tool results.

```python
import anthropic

client = anthropic.Anthropic()

weather_tool = {
    "name": "get_weather",
    "description": "Get the current weather for a location.",
    "input_schema": {
        "type": "object",
        "properties": {"location": {"type": "string", "description": "The city name."}},
        "required": ["location"],
    },
}

response = client.messages.create(
    model="claude-opus-5-6",
    max_tokens=16000,
    thinking={"type": "adaptive", "display": "summarized"},
    tools=[weather_tool],
    messages=[{"role": "user", "content": "What's the weather in Paris?"}],
)

tool_results = [
    {
        "type": "tool_result",
        "tool_use_id": block.id,
        "content": "Current temperature: 72°F",
    }
    for block in response.content
    if block.type == "tool_use"
]

continuation = client.messages.create(
    model="claude-opus-5-6",
    max_tokens=16000,
    thinking={"type": "adaptive", "display": "summarized"},
    tools=[weather_tool],
    messages=[
        {"role": "user", "content": "What's the weather in Paris?"},
        {"role": "assistant", "content": response.content},
        {"role": "user", "content": tool_results},
    ],
)

for block in continuation.content:
    if block.type == "text":
        print(block.text)
```

The answer to display comes from the blocks of `continuation` whose `type` is `text`.